**Encoding an array or object once for all platforms in Claude Desktop on 3P**

An administrator writing only a macOS profile can express an array or object value natively, since Claude Desktop on third-party (3P) treats `<array>` and `<dict>` as their JSON equivalents. For a form that every platform accepts, put the entire JSON text, such as `{"X-Org-Id":"team1"}`, into one string. Windows stores that text as `REG_SZ`, and a `.mobileconfig` holds it in a single `<string>` element. This JSON string is the portable encoding.